An observability engineer runs an internal server that gathers exported data from developer tools. She wants Claude Code's exports to arrive there, but the company's web traffic goes through a proxy that often cannot see internal machines.

The HIPAA settings example in the anthropics/claude-code repository covers this setup. In `settings-hipaa.json`, she points `OTEL_EXPORTER_OTLP_ENDPOINT` at her own collector. She then adds the collector's host to both `NO_PROXY` and `no_proxy`, next to the entries `localhost` and `127.0.0.1`.

Listing the collector there sends exports straight to it, which matters because a corporate proxy often can't reach an internal host. The two loopback entries keep local HTTP MCP servers and other loopback endpoints off the proxy.

One exception applies. If the proxy is the only route to the collector, she leaves just `localhost` and `127.0.0.1` in the two variables.